Messages API availability on Claude Platform comes down to one status and one model scope: "Available" for all models. That pairing holds identically on the Claude API, Amazon Bedrock, Amazon Bedrock (bedrock-runtime), Claude Platform on AWS, both variants of Claude Models on Google Cloud (Anthropic managed and Google managed) and Microsoft Foundry. The Messages API, which provides direct prompting access to Claude, has no listed exclusion for any particular model or any particular supported platform.